**Q: To save tokens, I'd like to trim my tool list and shorten the system prompt on follow-up calls. Is that safe with extended thinking on Claude Sonnet 5.5?**

Avoid it. When you use extended thinking with tools in the Claude API, the system prompt, the tools and the thinking configuration should match between calls of the same conversation. Reuse the same values on every follow-up request.

On Claude Sonnet 5.5, a thinking block is bound to the prefix that produced it: the system prompt, the `tools` array and every earlier message. Replaying the block after changing any of these means it no longer matches its conversation. Accounts created on or after August 31, 2026 get a 400 by default. Older accounts can opt in through the `thinking-binding-controls-2026-08-01` beta header, setting `thinking.block_binding.prefix_mismatch_behavior` to `"error"` or `"drop_block"`.